The backend of a satellite imagery app runs in short-lived functions. Its developer worries that a six-minute image stitching job will force a call to Claude to stay open the whole time while the model stands by.

With async tools on the Claude Messages API, no request is open during that period. The application answers the stitching call right away with a `tool_result` whose `status` is `"running"`. Claude, having nothing else to do or say, calls the wait tool declared in `tools`, and the response ends with this block:

```json
{ "type": "tool_use", "id": "toolu_02", "name": "wait", "input": {} }
```

The application simply leaves that `wait` call unanswered until stitching finishes. Only then does it make the next request, whose new `user` message holds a `tool_result` for `toolu_02` and a second `tool_result` for the stitching call with the outcome.